**Q: A proxy in front of our identity provider rewrites the issuer hostname. Can I point the Claude apps gateway at the metadata document directly?**

Use `discovery_url` in the `oidc` block of `gateway.yaml`. Normally the Claude apps gateway derives the location of the OpenID Connect discovery document from `issuer`. With `discovery_url` set, it fetches the document from that URL instead, which suits identity providers behind a proxy that rewrites the issuer host.

The URL has one format rule: its path must contain `/.well-known/`. Keep `issuer` in the file too, as it remains a required field.

```yaml
oidc:
  issuer: https://idp.example.com
  discovery_url: https://idp-proxy.example.com/.well-known/openid-configuration
```